Viktor, who handles operations for a regional news site, copied his list of token locations to `/etc/agent-proxy/secrets.yaml` on a Linux VM. He hasn't yet told the service that the file exists.

The self-hosted Agent Proxy for Claude Code is pointed at its secrets file by the environment variable `SELF_HOSTED_AGENT_PROXY_SECRETS_FILE`. On the proxy's VM, Viktor opens a drop-in file for the proxy's unit, its systemd service file:

```bash
sudo systemctl edit agent-proxy
```

He adds these lines and saves:

```ini
[Service]
Environment=SELF_HOSTED_AGENT_PROXY_SECRETS_FILE=/etc/agent-proxy/secrets.yaml
```

Then he restarts the proxy:

```bash
sudo systemctl restart agent-proxy
```

A file that doesn't parse stops the proxy from starting, and a long outage can end running runners, so he checks right away that `/readyz` answers 200.